A deck can be drafted from notes, reports, or earlier work in a conversation, and a one-pager or prototype can get its first draft on the firm's design system from a description. The first job belongs to Claude Slides and the second to Claude Design. Either product's drafts export to PDF or PowerPoint. According to Anthropic's guide "The AI investment firm," both are in beta, and the decision on when to enable them rests with Enterprise admins.